**Briefing: Juno, a health assistant built on Claude**

**Product.** Juno serves people living with chronic illness. They speak or type to it about how they are feeling each day, and the assistant turns those exchanges into symptom patterns and summaries ready for a doctor, drawing on the medical history and biometrics that users supply. Claude powers both the voice agent and the text agent.

**Origin and scale.** The product took shape during Y Combinator's Spring 2026 batch, when a two-person team had to ship fast. According to the Claude customer case study on the company, Juno had onboarded more than 100,000 patients since launching in October, and those two people built and maintained the app using Claude Code, Anthropic's agentic coding tool.

**Reported results.** The case study gives two product figures:

- Next-day retention increased 10% across 4,000 users after Juno used Claude's large context window to process its onboarding flow.
- First-conversation conversions rose 3-4% after Juno moved from Claude Sonnet to Claude Opus. The case study names these models without version numbers.

**Working method.** "Being a team of two, you have to be extremely efficient," said co-founder and CEO Marshall Gould. Alongside Claude Code, the founders use Claude Cowork, which completes tasks autonomously for non-technical knowledge work. At Juno, Cowork can carry a job such as building a pitch deck most of the way to done without help. When the work is heavier, the founders start large batches of agents, at times around 100 at once, that work a complex build in parallel.